A logistics company runs a service that sorts incoming freight emails by urgency. All of its AWS code already talks to Amazon Bedrock through the Converse API, and an older batch script uses InvokeModel. The developer wants to add Claude Haiku 4.5 and wonders whether the model is reachable through those same two APIs.

It is. In addition to the main Amazon Bedrock offering, Claude Haiku 4.5 is served on Bedrock's `bedrock-runtime` endpoint, and that endpoint is the one that provides InvokeModel and Converse. Both the email sorter and the batch script can therefore stay on the APIs they use today.

Requests on `bedrock-runtime` name the model with a Bedrock-style ID:

```
global.anthropic.claude-haiku-4-5-20251001-v1:0
```

Claude Haiku 4.5 is a legacy model that remains available. Anthropic suggests considering a migration to Claude Haiku 5.5, the current Haiku model.